Anthropic's guide "Zero Trust for AI agents" separates two kinds of safeguard when it turns to AI governance. Technical controls enforce security, while governance policies determine when and how an organization uses AI. The guide observes that many organizations discover during incidents that their existing policies provide inadequate guidance for agentic systems, that is, systems built on AI agents.